The Claude Files API stores each upload as a fixed object: it can't be modified or renamed afterward. Changing the content takes two steps, uploading a new file and deleting the old one. Two caps apply to what you store, namely 500 MB for each file and 1 TB for each organization. The cleanup step in the Anthropic Python SDK, where `file_id` is the outdated file's ID, looks like this:

```python
client.files.delete(file_id)
```